Freelance strategist Noor works inside the systems of two different agencies, each with its own account in the same agency software, and she wonders whether one setup in Claude will reach both, or whether a team lead can sign in once for everybody. For the Productive connector on the Claude marketplace, the answer to both is no. Each user connects individually with their own Productive login, and the connection authorizes access only to that account. One connection also covers one Productive organization at a time. Noor therefore signs in with her own credentials, and the connection she makes reaches one agency's organization, not both at once.